A messy header in a new reference file is best handled by a `preprocess` hook that writes out a clean CSV, rather than by stacking `read_csv` options, according to the anthropics/healthcare fraud-detection skill's REFERENCE-DATA.md. When the header is already clean, `{table, glob}` is the whole ingest spec. The full form is `ingest:{table, glob, opts?, select?}`, and it sits beside `name`, `url`/`title`, `out` and `note` in a new entry appended to `SOURCES` in `fetch-reference.js`.